**Using AWS credentials to archive an agent**

An AWS access key ID, secret access key and session token authenticate the documented curl request that archives a Managed Agents agent on Claude Platform on AWS; that request has no `Authorization: Bearer` header with an API key. The key pair goes to `--user "$AWS_ACCESS_KEY_ID:$AWS_SECRET_ACCESS_KEY"`, and the token goes to `-H "x-amz-security-token: $AWS_SESSION_TOKEN"`. The option `--aws-sigv4 "aws:amz:$AWS_REGION:aws-external-anthropic"` selects AWS SigV4 for this call to the beta Archive Agent endpoint.